A mathematics tutor wants two generated images for a lesson: one showing overlapping waves, another showing a shape that repeats at smaller scales. The algorithmic-art skill in Anthropic's anthropics/skills GitHub repository has an example philosophy (a written concept later expressed in p5.js code) for each idea.

In "Quantum Harmonics", particles start on a grid, each carrying a phase value that evolves through sine waves. When particles are near one another their phases interfere: constructive interference creates bright nodes, and destructive interference creates voids.

"Recursive Whispers" concerns self-similarity across scales. L-systems or recursive subdivision generate branching, tree-like forms in which each branch is slightly randomized but constrained by golden ratios. Line weights diminish with each recursion level, and subtle noise perturbations break perfect symmetry.